**Missing tool results in my Bedrock thread stream**

*My handler listens for `agent.tool_result`, since built-in tools are run for the agent and I assumed that's the only type they'd produce. Could that be why I see fewer results than tool calls? This is Managed Agents on Amazon Bedrock.*

It could be, because that assumption is wrong. On the thread event stream of the Managed Agents beta on Amazon Bedrock (`GET /anthropic/v1/sessions/{session_id}/threads/{thread_id}/stream`), the result of a built-in tool call can come as a `user.tool_result` event or as an `agent.tool_result` event. A client that matches only one of the two types can miss results. Check for both in your event handler, and treat either one as a possible result of a built-in tool call.